**Q: Isn't `anthropic-version` mandatory? I'm scripting workspace removals from telemetry destinations and want to know whether I must send it, and with what value.**

For the Claude API's Remove a Telemetry Destination Workspace endpoint, `anthropic-version` is an optional string header. Anthropic's reference examples for this endpoint do include it, with the value `2026-10-21`. The same value appears in the examples for the Claude API, Claude Platform on AWS, and Google Cloud (Anthropic managed).

Here is the header in a request that removes one workspace from a destination's list:

```bash
curl https://api.anthropic.com/v1/organizations/telemetry_destinations/$DESTINATION_ID/workspaces/$WORKSPACE_ID \
    -X DELETE \
    -H 'anthropic-version: 2026-10-21' \
    -H "Authorization: Bearer $ANTHROPIC_API_KEY"
```